An agent that Bashir built for a bike-repair chain hung for an hour on an unresponsive parts supplier. On another day it fed a garbled reply straight to the model. Afterward, nobody could say which calls had been made.

Bashir's agent is a Model Context Protocol (MCP) client, the side that calls tools on servers. The security considerations in MCP specification version 2026-07-28 include four client recommendations that fit his problems. Clients SHOULD:

* validate tool results before passing them to the LLM
* follow the `$ref` resolution requirements when validating tool inputs and outputs against `inputSchema` and `outputSchema`
* implement timeouts for tool calls
* log tool usage for audit purposes

`inputSchema` describes a tool's arguments, and the optional `outputSchema` describes its structured results. A timeout addresses the hang, result validation catches the garbled reply, and the log records which tools ran.